Claude Code's Bash sandboxing, once turned on, confines where Claude's shell commands can write files. By default there are two writable places: the folder in which you started Claude Code, and a temporary folder that Claude Code creates. A write aimed at any other location can fail. Writing a file directly into your home folder is one example of a write that falls outside both of those places and can be blocked.